**Simplest plan: give our analysts `s3:GetObject` on the whole EFS bucket so they can look at transcripts. Any downside?**

Scope it more narrowly. The KMS key of an Enterprise Frontier Safeguards (EFS) bucket also encrypts the retained data, so these users should have no S3 grant on other folders. In their own IAM policies, allow:

- `s3:GetObject` under `transcripts/`, `review-cases/`, `review-responses/`, `review-summaries/` and `review-notices/`
- `s3:ListBucket`, restricted to those folders with an `s3:prefix` condition
- `kms:Decrypt` on the key

If they need earlier versions of a file, add `s3:GetObjectVersion` and `s3:ListBucketVersions` under the same limits. The CloudFormation stack itself stays unchanged.